**I ran my first smart report in Claude Enterprise. Which parts matter if I'm trying to control costs?**

A smart report breaks down a team's spend from a sample of transcripts. Concentrate on these sections:

- **Cost per session by type of output** shows which work is expensive to produce, so you can judge whether the cost matches its value.
- **Most common frictions** and **Inefficiencies** reveal rework loops and sessions with no usable output, which are spend with no return. Repeated friction often points to a connector or setting you can turn on in minutes.
- **Recommendations** lists recurring workflows you can package as shared skills. After rollout, track a skill's cost and ROI in the Skills view of Analytics.
- **Most expensive sessions** shows where spend concentrates.

Use the report for adoption and investment planning, not for individual performance evaluation.